Execution artifacts and outputs left in a sandbox container by Claude's tool-calling scripts are retained for as long as 30 days, along with the other container data. The reason is shared infrastructure: those scripts run in the very containers that the code execution tool uses. This retention applies to programmatic tool calling on the Claude API (`/v1/messages` with the `code_execution` tool, version `code_execution_20260120` or newer), a feature that is ineligible for zero data retention.